**Decision guide: does your agent design fit Amazon Bedrock?**

Claude Managed Agents on Amazon Bedrock is in beta and differs from the Claude API version. Sort each requirement of your design into one of three groups.

**A replacement exists.**

| You need | On Amazon Bedrock |
| --- | --- |
| Sessions that start on a schedule | Scheduled deployments aren't available. Start sessions with Amazon EventBridge Scheduler. |
| Control over a session's spending | Session budgets aren't available. Track the session's `usage` field (`Usage` in C# and Go) in your application. |
| A say in where the model runs | The inference geo setting isn't available. Pick the location with the model ID's prefix, such as `us.`, `eu.` or `global.`. |

The model ID in the last row is an inference profile ID, for example `us.anthropic.claude-sonnet-5-5` in a US region. Every new agent needs one, together with an IAM role.

**A narrower version exists.** Multiagent orchestration, in which several agents work together, is limited to the `coordinator` type. A design built on `multiagent_20261001` or on advisors has to be reworked.

**The feature is absent.** Amazon Bedrock doesn't offer these:

- Credential vaults
- Dreams
- Dynamic workflows
- Fast mode
- GitHub repository resources
- Session outcomes
- Webhook notifications

Consider a nightly report produced by a coordinator and its subagents. The orchestration type is supported, EventBridge Scheduler can start the session, and the application can watch `usage`. If the same design expects a webhook notification when the report is done, or attaches a GitHub repository resource, those parts must change before it can run on Amazon Bedrock.